`BetaDream` is the object that represents a dream in the Claude API. A dream is an asynchronous job: it reads a memory store and past sessions, then writes a reorganized version of that memory store. Dreams belong to the Dreams API, which is in research preview, and the Cancel a Dream endpoint returns this object.